**Activate External Storage (Claude API)**

Activate External Storage is a beta Organization endpoint in the Claude API that verifies pending External Storage and makes it available. External Storage is a bucket registered from the organization's own cloud account.

```
POST /v1/organizations/external_storage/{external_storage_id}/activate
```

Storage that is already available, active or draining comes back unchanged, and no check is run on it.